An analyst-notebook product builds a per-customer usage report, and the import job crashes on a row that has no customer ID. The developer's first thought is to discard it as corrupt data.

The row is valid. This app uses Linked billing in Claude Platform OAuth (beta) and reads the Usage and Cost Analytics API grouped by `user_profile_id`, the ID of the user profile that represents a customer. A row in which `user_profile_id` is null collects two kinds of usage. One is usage that named no profile. The other is usage metered outside requests, with code execution container time as an example.

The import job should accept null in that field and show the row on its own line, perhaps labeled as unattributed. Dropping it would leave that usage out of the report's totals, including any container time the notebooks consumed through code execution.